"No silent supplement" is a rule in the pia-generation skill of Anthropic's claude-for-legal privacy-legal plugin. It applies when a query to the configured legal research tool returns few or no results on a regime's DPIA or risk-assessment triggers, or on its lawful-basis rules. In that case Claude is told to report what was found and stop. It must not fill the gap from web search or model knowledge without asking first, since a lawyer decides whether to accept lower-confidence sources.